Code waiting for outcome evaluation to conclude in the Claude Managed Agents beta should keep listening when it sees `needs_revision`, because that result means another cycle is coming. It can stop on `satisfied`, `max_iterations_reached`, `failed` or `interrupted`, all of which are terminal. These results belong to `span.outcome_evaluation_end`, the event completing a cycle. Evaluation of the outcome (the goal defined for the agent) is opened by `span.outcome_evaluation_start`, with `span.outcome_evaluation_ongoing` acting as a heartbeat in between.